**Q: As I understand it, the Claude API call that sets a rate-limit override on a workspace is also the one that clears it. Is that so?**

That is right. Set Workspace Rate Limits, one of the Claude API's Organization endpoints, both sets and clears rate-limit overrides:

```
POST /v1/organizations/workspaces/{workspace_id}/rate_limits/{rate_limit_id}
```

Each request applies to one rate-limit group in one workspace. The path takes two IDs, `{workspace_id}` and `{rate_limit_id}`. To read a workspace's rate limits rather than change them, use List Workspace Rate Limits, which is a `GET` to `/v1/organizations/workspaces/{workspace_id}/rate_limits`.